A change to the built-in tools of Claude Managed Agents does not alter a toolset version that already exists. Each version is static, and updates to the underlying tools appear as a new version of the toolset. Developers therefore know exactly what a version contains. The version is visible in the toolset's name, where `agent_toolset_20260401` carries the identifier `_20260401`.